**What would an automated guard for Claude prompt caching look like? I'd rather not eyeball responses by hand.**

Two standing checks work well, and either beats a one-time look at setup. The first is an integration test that sends the same cached request twice and asserts that the second response read from the cache. With `response` holding the second result in Python:

```python
assert response.usage.cache_read_input_tokens > 0
```

`cache_read_input_tokens` counts the tokens served from the prompt cache on that request. The second option is monitoring on the response `usage` fields.

Whichever you choose, re-verify through `usage` whenever the code that assembles the prompt changes. A broken cache produces no error on the Claude API, so these fields are the only ground truth that caching still works.